One false condition is enough to leave the first install running while you set up its replacement in a certificate option change on an MCP tunnel in Claude Enterprise. Keep it in place if the certificate authority (CA) that the new install needs is already on the tunnel. Do the same if no other install uses the tunnel's second CA, or if an install other than an added host shares the first install's CA. Only when none of these cases applies do you perform early removal.